**Asking for content, style and publishing help together**

To get a site that draws on real career material, looks the way its owner wants and can be published by a beginner, the request has to cover all three needs. A person might write, "Assume I've never deployed a website," ask for a high-end creative agency feel instead of a corporate template, rule out excess symmetry and AI-looking gradients, and point to an attached resume and project descriptions. Those elements, placed in a single message, make up the initial portfolio prompt to Claude.